Waiting for the first piece of a big tool parameter, for example a source file that Claude is composing for a file-writing tool, takes longer when the Claude API buffers and checks the value before sending it. Applications sensitive to that delay can have the buffering and JSON validation skipped, so the input flows to the client during generation and may be incomplete or malformed. This stable capability is named fine-grained tool streaming.